**The Models tab of the custom role editor (Claude Enterprise plans)**

The Models tab of the role editor is where a custom role's model access is set. It controls which Claude models the role can use and the maximum effort level members can select on each of those models. The role's default model and default effort level are set there as well. Custom roles affect only members whose role is set to "Custom."